Camille does her mobile app work in VS Code and likes every coding session there to be reachable remotely. She would rather make that choice once, with a single switch, than think about it each time a new session begins.

The feature is Remote Control in Claude Code, and the VS Code integration has a switch that covers all sessions. Claude Code 2.1.203, released July 7, 2026, added a Settings toggle in VS Code labeled "Enable Remote Control for all sessions".

Camille opens Settings in VS Code, finds "Enable Remote Control for all sessions" and turns it on. The release listed this toggle as a VS Code addition, so that is where she looks for it. If it is missing, her Claude Code version may be older than 2.1.203.